**Q: Polling Claude Managed Agents sessions for status feels wasteful. Any push option?**

Webhooks cover this. Claude Managed Agents (beta) can notify your application when a session's state changes, so no polling loop is needed.

Setup and handling come down to three points. First, you register the receiving endpoint in the Console. Second, your receiver verifies each delivery with HMAC, a signature check that confirms the delivery is authentic. Third, the payload is thin, meaning it carries little detail by itself, so your handler fetches the details from the API after the notification arrives. A typical handler therefore verifies the HMAC, reads the small payload, and then makes the fetch.